**`credential_host_restricted` on a credential request**

On a request to change a Bundle's credentials, `credential_host_restricted` (status `400`) means that a domain entry stands in the way of one of the credential's hosts or its token endpoint. The message from the Claude Tag API, a beta for Claude Enterprise organizations only, calls the entry a network rule:

```text
{allowed_hosts or auth.token_endpoint}: a network rule of the organization blocks requests to a host, or holds them for approval
```

The entry can sit in any Bundle, including one that's attached somewhere else. It counts even when it blocks only some methods or paths.